**Is there anything on the Claude marketplace for looking up American law where I can actually check the sources?**

Yes. Paxton Legal Research is a listing from Paxton on the Claude marketplace, built for researching U.S. law inside Claude. Its tagline reads "Research U.S. law in Claude—with citations you can open and verify." The point of the listing is that a legal research question becomes a set of authorities you can inspect, so you can open the cited material and check it yourself. Paxton also states that legal research requires professional review, which means the citations give you something to verify rather than a finished legal conclusion.